**What does "Dependencies install from a lockfile" mean on my Claude plugin directory submission?**

It means the root of your plugin folder has `package.json` next to a lockfile, and the plugin is held for a reviewer as a result. Four lockfile names trigger it:

- `package-lock.json`
- `npm-shrinkwrap.json`
- `bun.lock`
- `bun.lockb`

The hold exists because Claude Code installs the packages in that lockfile when a user installs the plugin. It happens even when the plugin passes every other check. If you bundle the package's code into the plugin instead, this install finding no longer applies, although a reviewer hold can still come from the checks on the bundled file.